Nadia, a front-end developer at a weather-data company, wants her firm's logo to be available to applications that connect to its Model Context Protocol (MCP) server. She has a folder of image files and no idea how to describe one of them in protocol terms.

The MCP 2026-07-28 schema provides the `Icon` type, an optionally-sized icon that can be displayed in a user interface:

```ts
interface Icon {
  src: string;
  mimeType?: string;
  sizes?: string[];
  theme?: "light" | "dark";
}
```

Only `src`, a URI pointing to the icon resource, is required. `mimeType` overrides a missing or generic MIME type, `sizes` lists the sizes at which the icon can be used, and `theme` says which background it was designed for. Nadia begins with `src` alone and adds the others where they apply.